A psychology graduate student is curious whether academic work on facial and vocal expression has ever turned into a technology company. Alan Cowen, founder of Hume AI, is an example. According to Anthropic's case study on Hume AI, Cowen pioneered the use of AI to understand human emotions during his PhD research in Psychology at Berkeley. Looking back, he said that about 15 years earlier people interested in expressive behavior, voice and facial expression "were classifying it in a reductive way." The case study says his research revealed that traditional approaches missed over 80% of the information present in human expressions. That line of work eventually led him to found Hume AI in 2021.